Mei leads a small mobile team. After updating Claude Code, she notices that its reviews of her changes no longer list the small nitpicks she used to see. Before a release she wants those back.

The cause is a change to `/code-review` in Claude Code 2.1.348. In the terminal and in the cloud, on Opus 5.5 and Fable below max effort, `/code-review` looks for missed bugs and hides minor findings.

Two flags show the hidden findings, `--include-nits` or `--include-pre-existing`:

```
/code-review --include-nits
/code-review --include-pre-existing
```

The conditions are specific. The changelog ties the change to terminal and cloud use, to the models Opus 5.5 and Fable, and to effort levels below max. Mei runs Opus 5.5 below max effort in her terminal, so the change applies to her.